**Q: Our backend has Go and Java agents. When a lookup tool fails, I'd like Claude to get a friendly "try another ID" hint instead of the raw failure. Possible?**

Yes, but from inside the tool. The Claude tool runner (beta) in Go and in Java does not currently support intercepting tool errors before Claude receives them. An error returned by a Go handler, or an exception thrown by a Java tool function, is converted automatically into a tool result flagged `is_error: true`.

To choose the wording, handle the failure yourself. In Java, catch the exception within the function and return your own content. In Go, return a result in place of the error:

```go
if err != nil {
	return anthropic.BetaToolResultBlockParamContentUnion{
		OfText: &anthropic.BetaTextBlockParam{Text: "Record not found. Try another ID."},
	}, nil
}
```